**Q: Is there a way to see which of my Claude Code skills are eating context, and whether I even use them?**

Run `/skill-doctor`. It shows what each of your skills costs in context alongside how often it gets used, which is the information you need to choose which ones to switch off. Where the report appears depends on how you launched Claude Code. In an interactive session it opens in the **Stats** tab of the `/plugin` manager. In non-interactive mode, with the `-p` flag, Claude Code prints the report as text. The command needs Claude Code v2.1.252 or later, is unavailable in sessions that skip feature-flag fetching, and has to be run in the terminal on the machine hosting the session, not over Remote Control.